**How much allowance is left once old messages are gone?**

Add up the usage of all the messages your client has dropped from the conversation so far, then take that sum off the full allowance. Dropped messages worth 45,000 tokens leave 83,000 of a 128,000-token allowance. That difference is what the Claude API expects as `remaining` in a task budget (beta, `task-budgets-2026-03-13`), placed inside `output_config`. The Python form is:

```python
tokens_spent_so_far = 45000

output_config = {
    "task_budget": {"type": "tokens", "total": 128000, "remaining": 128000 - tokens_spent_so_far}
}
```

The `total` field still holds 128000. Content left in the request, including a summary you added, is not part of the sum.